**Q: To stream a reply in the Anthropic Rust SDK, do I need a special streaming params struct or a different URL?**

Neither. Streaming is a separate method on the same resource. `client.messages().create_stream(...)` accepts the same `MessageCreateParams` as `client.messages().create(...)`, and both send `POST /v1/messages`. What changes is the value you get after awaiting the call. With `create`, the result is one complete `Message`. With `create_stream`, the result is an `EventStream<MessageStreamEvent>`, a stream of message events. Choose `create` when your Rust code wants the finished message as a single value, and choose `create_stream` when it should handle the response as a stream.